To turn a raw YUV file recorded through the Zoom SDK into an MP4, this command is used:

```bash
ffmpeg -video_size 640x360 -pixel_format yuv420p -f rawvideo -i video.yuv -c:v libx264 output.mp4
```

To watch the unconverted file instead, the same size, pixel format and `rawvideo` flags go to the player:

```bash
ffplay -video_size 640x360 -pixel_format yuv420p -f rawvideo video.yuv
```

The size after `-video_size` must be changed to match the dimensions of the recorded output. Both commands appear in the Raw Recording guide of the Zoom plugin in Anthropic's knowledge-work-plugins repository.